**My agent tried to file an issue in the wrong project. Can I refuse and point it to the right one in the same step?**

Use `deny_message`. In Claude Managed Agents (beta), a call waiting for approval is answered with a `user.tool_confirmation` event, and a denial can carry an explanation:

```json
{
  "type": "user.tool_confirmation",
  "tool_use_id": "sevt_011CZkZcNqT9bT4Xuw6Zr3Mo",
  "result": "deny",
  "deny_message": "Do not create issues in the production project. Use the staging project."
}
```

The denied tool does not run. The agent receives a tool result saying the call was rejected, and your message is included in it. Java and PHP name the field `denyMessage`, while C# and Go use `DenyMessage`. This applies only to calls whose `evaluated_permission` is `ask`.